A finance analyst hears that his company's admin is about to remove one of his Claude Tag sessions, and Claude Tag is still partway through a task in it. He asks whether the task will finish anyway, and whether the session can be brought back if he needs it later.

Both answers are no. Anthropic's December 4, 2026 announcement, which let Enterprise organizations delete Claude Tag sessions, lists three consequences. Deletion stops any work still running in the session. Any output that isn't saved yet is lost. The session can't be restored afterward.

The analyst should ask the admin to wait until the running work ends, then save the output he wants to keep before the deletion goes ahead. The session's transcript is deleted along with it.